# How to deploy customer-owned storage on Amazon S3 with CloudFormation

Enterprise Frontier Safeguards (EFS), a beta feature of Claude Platform, offers customer-owned storage, which keeps a workspace's Sealed Safety Data in a bucket in your own cloud account. These steps create an Amazon S3 bucket, its KMS key and the IAM roles from one CloudFormation file.

1. **Collect the file.** As an Organization Admin, open the **Connect storage** dialog in the Claude Console, enter the bucket's details, and stop at **Create in AWS**. That step provides the setup file and its commands with your values filled in. Save both, because the Console stops showing them once **Test setup** passes.
2. **Use only that file.** For a new bucket, the dialog's file is the one to run. It creates seven IAM roles.
3. **Confirm the account.** Put the file in an empty folder, and from there run:

   ```bash
   aws sts get-caller-identity
   ```

   The output must show the AWS account meant for the bucket.
4. **Check the region.** Everything goes in the region you entered in the dialog. If the file's header names a different region, your entry in the dialog still applies.
5. **Deploy.** In the same terminal, run the dialog's deploy command exactly as shown. The stack is named `anthropic-storage-<RoleDigest>`, where `RoleDigest` is a 20-character value already present in the command. The template refuses any other stack name.

A working deploy prints `Successfully created/updated stack` followed by the stack's name. Return to the dialog and click **Test setup**. When a colleague runs the file in AWS for you, send them the file and commands, and wait until they have finished before clicking it.